**Resize and bulk-create in the Canva plugin for Claude: a comparison**

Among the six skills of the Canva plugin for Claude, two suit a user who needs several outputs from one request. They start from different material, and one of them carries a plan requirement.

| | Resize | Bulk-create |
|---|---|---|
| Starting point | An existing Canva design | Spreadsheet data and a brand template |
| Result | The design resized for Facebook, Instagram and LinkedIn in one step | Designs generated in bulk |
| Example prompt | "Resize design DABcd1234ef for all social media platforms" | "Bulk create designs from this spreadsheet using my brand template" |
| Plan condition stated in the listing | None specific to this skill | Canva Enterprise plan required |

On resizing, the plugin's listing says that the skill handles all major social platforms in parallel and uses exact pixel specifications. Bulk-create takes its content from a spreadsheet and builds the designs on brand templates, and a user needs Canva Enterprise to run it.

Both skills share the plugin's general condition, which is a connection to the Canva MCP server. That server is what the plugin, found in the Claude plugin marketplace, connects Claude to so that designs can be created, edited, reviewed, resized and brand-checked through conversation.

The other four skills edit existing designs, check brand-kit compliance, give structured design feedback and implement comment feedback automatically.